**Q: Beginner question: if Anthropic runs web search for me, can one Claude API request keep searching as long as it needs to?**

Not without limit. Server-side tools such as web search and code execution run on Anthropic's infrastructure inside a sampling loop that the API drives for you, and that loop has an iteration limit. When a turn reaches the limit, the API returns a response with `stop_reason: "pause_turn"`.

That value means the turn is unfinished, and continuing it is the client's job. Append the response to `messages` as a new assistant message, unchanged, then make another API request. The server resumes where it left off. The next response can be paused too, so cap how many times your code resumes in order to prevent an infinite loop.